Connecting Claude Tag to Google produces two things: a credential, and an allowed-websites rule covering the Google hosts that the connector uses. An admin can arrive at that result in two ways. An admin who holds a GCP service-account key picks **Custom connector**, while one who plans to sign in with a Google account picks **Google Drive**, **Google Calendar**, or **Gmail**. All of these entries appear in Claude Tag's **Add a connector** dialog.